Priya is writing an internal briefing on how the Model Context Protocol (MCP) community organizes itself. She has found a proposal from 2025 and wonders whether she can quote it as today's binding rule.

That proposal is SEP-1302, "Formalize Working Groups and Interest Groups in MCP Governance". It is a Standards Track proposal, created on 2025-08-05 by tadasant, with no sponsor listed. Its status is Final, and it is preserved as a historical record of the design as accepted. Changes made to the protocol after finalization do not appear in it.

Priya can cite SEP-1302 to show what was accepted and who authored it. For authoritative requirements, she should check the current MCP specification and its changelog and base those parts of her briefing on them.